A school district's IT specialist, Hannah, has written test questions so explicit that they practically tell a language model which lookup to run. Teachers rarely ask that precisely, and she wants to see what happens when the path is less obvious.

The MCP Server Evaluation Guide in the mcp-builder skill of Anthropic's anthropics/skills repository says to include ambiguous questions when evaluating an MCP server, which provides tools to an LLM. Such questions may be ambiguous, or they may require difficult decisions about which tools to call. Their purpose is to force the LLM to potentially make mistakes or misinterpret. One condition holds: despite the ambiguity, there must still be a single verifiable answer. Hannah drafts a question that could plausibly begin from either course records or room records, then confirms that only one value correctly answers it.